**Code review question. A contractor left us 200 lines that rebuild Claude messages from raw stream events and trap failures. Keep or replace?**

Lean toward replacing them. The recommended practice for Messages API streaming error recovery is to rely on the message accumulation and error handling already built into the Anthropic SDK. Accumulation means assembling streamed events into one message. In the Python SDK, for example, this call streams internally and returns the complete `Message` object:

```python
import anthropic

client = anthropic.Anthropic()

with client.messages.stream(
    model="claude-opus-5-6",
    max_tokens=1024,
    messages=[{"role": "user", "content": "Hello"}],
) as stream:
    message = stream.get_final_message()
```

The result is identical to what `client.messages.create()` returns. Your own recovery logic still has to respect content types: tool use and thinking blocks can't be partially recovered, and interrupted streams with structured outputs or strict tools must be resent.